**Anthropic's internal physics set versus public CritPt**

Anthropic's internal physics set contains 70 research-level problems adapted from the public CritPt benchmark (Zhu et al., arXiv:2509.26574, 2025). Expert reviewers corrected the problem statements. Claude Opus 4.6 grades each answer with partial credit, using the set's grading prompt, against expert reference solutions that aren't public. Scores on this set therefore can't be compared with published CritPt results. A reported score is the mean grade over a problem's attempts, averaged over problems, in points out of 100.